`mcp.qase.io` is the address that the Qase connector in one Claude marketplace plugin connects to. That plugin offers agentic QA quality-intelligence for Qase projects, including failure triage and release-readiness gating, and its listing says it works through the Qase MCP server. The connector is listed simply as "Qase," and the plugin that includes it is Quality Supervisor.